**Two opposite errors in redacting an 8D**

Redacting an 8D problem-solving report for a customer can fail in two ways: sensitive content may remain, or content that the customer needed may be cut. A clean customer copy gives no view of the removals. Approval is therefore attached to the diff, which lists each change between the internal and customer versions, and the quality owner signs off on that diff rather than on the finished redacted text. Anthropic's Claude for Manufacturing plugin sets this rule in its root-cause-capa skill.